`chat_enabled` and `claude_ai_design_enabled` are update types within the `ClaudeOrganizationSettingsUpdated` activity of the Claude Compliance API. An `updates` entry of type `chat_enabled` means the organization's chat setting was changed, and one of type `claude_ai_design_enabled` means its Claude Design setting was changed. Each entry has an optional `current_value` and an optional `previous_value`, both boolean or null. The activities are listed by `GET /v1/compliance/activities`.